**The Lucid Connector for Claude**

Lucid is listed in the Claude marketplace as a connector, an integration that gives Claude a set of named tools for working with an outside product. Its tagline is "Ideate, diagram, and align teams." The first capability that its listing describes is diagram creation: a user can have Claude generate foundational Lucidchart diagrams directly from a conversation.

Four of the connector's tools are named for particular kinds of diagram. `lucid_create_erd` refers to the entity-relationship diagram, or ERD, which shows entities and the relationships between them. `lucid_create_mind_map` refers to the mind map, which branches ideas out from a central topic. `lucid_create_org_chart` refers to the organizational chart, which shows reporting structure, and `lucid_create_sequence_diagram` refers to the sequence diagram, which shows interactions between participants in order.

New diagrams are only part of what the connector covers. It also reaches material that already exists, letting a user search, retrieve, share and summarize existing Lucid documents without leaving Claude. The listing calls the integration a "digital bridge" for this reason.

The listing makes two claims about the benefit. It says that users can eliminate the bottleneck of context-switching, meaning the need to move back and forth between applications, and that they can give their AI the visual context it needs to accelerate their work. It applies these claims to two situations, one about new work and one about existing work: jumpstarting a new process map, and extracting insights from complex boards.